A support operations analyst is extending a Zoom Team Chat dashboard that used to show only her own messages so that it covers every agent on the account. She assumes the admin permission is simply a bigger version of the personal one, and plans to keep the reminders panel.

That assumption does not match Zoom's classic OAuth scope list in the Zoom plugin for Claude (`classic-scopes.md`, anthropics/knowledge-work-plugins). `chat_message:read:admin` views all users' team chat messages through five APIs: Get a message, Get a forwarded message, Retrieve a thread, List user's chat messages and List a user's chat sessions. Listing reminders, bookmarks and scheduled messages appears under `chat_message:read`, the current-user scope, and not under the admin one. She requests `chat_message:read:admin` for the account-wide message views and should not count on it for the reminders panel.